**If Claude prompt caching stops working in production, won't I see errors in my logs? We alert on failed requests already.**

Error alerts won't catch it. The most expensive prompt caching failure on the Claude API is silent: every request still succeeds, nothing is flagged, and you simply pay more because tokens aren't being served from cache.

The only ground truth is the `usage` object in each response. Its `cache_read_input_tokens` field counts tokens served from cache, `cache_creation_input_tokens` counts tokens written to cache, and `input_tokens` counts uncached tokens at full price. To learn whether caching works, look at those numbers, because a successful response tells you nothing about it either way.